The Claude Enterprise Analytics API reports organization-wide engagement, adoption, and cost data across Claude products for Claude Enterprise organizations. Its history has a fixed starting point: data is available only for dates on or after January 1, 2026. A reporting job that backfills an organization's history through this API should therefore use January 1, 2026 as its earliest date.